**Q: TypeScript, Claude Managed Agents. Which methods do I call to reattach to a session, and which one gets awaited?**

You need two calls, and both are on `client.beta.sessions.events` and take `session.id`. Await `stream()` to open the live event stream. Iterate `list()` with `for await` to walk the session's full event history.

```ts
const stream = await client.beta.sessions.events.stream(session.id)

for await (const event of client.beta.sessions.events.list(session.id)) {
  // past events
}

for await (const event of stream) {
  // live events
}
```

This skeleton shows only the call shapes. A working reconnect also dedupes on `event.id`, since an event can turn up in both loops, and it breaks out of the live loop on a terminal event.